A pharmacy supplier's developer tests Claude on Amazon Bedrock with a photo of loose bottle caps and a five-word question. The count comes back wrong by one, and she is ready to conclude that image counting won't work for her.

The short prompt is worth examining first, since simple prompts are a pitfall with Claude's vision capabilities. The Claude Academy course "Claude with Amazon Bedrock" shows an example: for a photo of 12 marbles, Claude answered "I count 13 marbles in this image". Given a step-by-step counting prompt, it replied "I count 12 marbles in this image", which was correct.

Before giving up, she should rewrite the text that accompanies her photo. The course's version has Claude number each object as it is identified, then check the total with a second method, such as counting row by row.